A model switch in Claude Code that a managed plugin's PreModelSwitch hook should have blocked can go through when the plugin or its hooks didn't load. Look for the failure in the **Errors** tab of `/plugin`. An empty tab calls for the debug log: launch a fresh session with `claude --debug`, change to another model, and read what it records. Once the repair is in place, whether your own or your admin's delivered by a plugin update, the command that gets the hooks running is `/reload-plugins`.